# How to get a Claude conversation running again with `drop_block`

Use these steps when the Claude API returns the 400 error saying a `thinking` block "is bound to a different conversation". They apply to models with preserved thinking, including `claude-fable-5-2`, `claude-opus-5-5` and `claude-sonnet-5-5`.

**1. Check for the exceptions.** If you removed a secret, personal data or injected text from the history, or if your requests turn thinking off, skip the remaining steps and remove the thinking by hand.

**2. Send the beta header.**

```text
anthropic-beta: thinking-binding-controls-2026-08-01
```

With an SDK, call the beta Messages method and pass the beta there.

**3. Set the mismatch behavior, with `type` as `"adaptive"`.**

```json
{
  "thinking": {
    "type": "adaptive",
    "block_binding": {
      "prefix_mismatch_behavior": "drop_block"
    }
  }
}
```

Your requests may not include `thinking` today. Adding it has no other effect, since adaptive thinking is already the default on these models.

**4. Read the response.** The request now succeeds because the API discards the invalid thinking blocks. Each discarded block is listed in the `input_transformations` array. If you get an error that still asks for the header, the header never reached the API.

**5. Repeat the setting on every later request in that conversation.** The API keeps no memory of `prefix_mismatch_behavior` from one request to the next.

**6. Save the setting alongside the conversation.** Fixing your code does not repair histories you have already stored. They still contain the change, so a resumed conversation needs `"drop_block"` too.